**Deciding what to cut from a skill**

An instruction that changes nothing, because the agent would have done the right thing anyway, should be removed, and one whose effect is uncertain should be tested. A whole skill can fall under the same doubt: good performance on the full task with no skill loaded suggests that it may contribute little. Authors of Agent Skills apply this standard by asking of every item, "Would the agent get this wrong without this instruction?"